`max_uses_exceeded` is the error code that the Claude API advisor tool (beta) reports when a request goes past its `max_uses` cap. That optional field limits how many times per request the executor model can consult the advisor model. Once the cap is exceeded, the error shows up inside the `advisor_tool_result` block, whose `content` is this object:

```json
{"type": "advisor_tool_result_error", "error_code": "max_uses_exceeded"}
```